**Switching sessions in the same terminal**

You can move from one Claude Code session to another without leaving the terminal. In a session started in that terminal, make sure the prompt is empty and press `←`. The conversation becomes a background session, and agent view (the `claude agents` list, in research preview) appears with that session's row already selected. If you don't want the left arrow to behave this way, open `/config` and switch it off through the `leftArrowOpensAgents` setting.